General-purpose surfaces are where most members of a Claude Enterprise organization get their first value from Claude. A surface is a place members use Claude, and the general-purpose ones are those an admin grants to every group in a broad rollout. Specialized surfaces are treated differently: holding them back keeps the organization from configuring boundaries for groups that would never use them. Claude Code shows why, since it runs inside the engineering environment and carries a boundary configuration that other surfaces don't have.